A scientist at a small drug-discovery company must narrow a long list of candidate targets. That means reading published papers and preprints, checking trials and consulting compound data, each in a different database. She asks whether Claude can be linked to those resources.

The bio-research plugin in Anthropic's anthropics/knowledge-work-plugins repository connects to preclinical research tools and databases, covering literature search, genomics analysis and target prioritization. Its aim is to accelerate early-stage life sciences R&D.

The plugin's connectors, which wire Claude to external tools via MCP servers, are PubMed, BioRender, bioRxiv, ClinicalTrials.gov, ChEMBL, Synapse, Wiley, Owkin, Open Targets and Benchling. It is one of 11 plugins that Anthropic open-sourced there, built for Claude Cowork and also compatible with Claude Code. In Cowork she installs it from claude.com/plugins.